"Will you see my Claude password?" a singer writes to the developer of a choir's sheet-music library, after hearing that members can soon log in with their Claude accounts.

The developer can say no. With signing in with Claude, a Beta Service on Claude Platform, the library never receives a user's Claude credentials. The singer signs in to Claude, and Claude's approval page shows the library app's name along with what it asks for. The request covers an identifier for her account. Her email address and name appear only if the app requests them.

When she approves, her browser goes back to the library's server, and the app receives a signed ID token with those details. A developer who wants to greet members by name or email them has to request those two items.